# Design note: protections that weaken during an Agent Proxy rollback

A rollback of Claude Code's self-hosted Agent Proxy puts an older proxy in the path of your sessions' requests, and an older proxy can ignore settings that the newer one honored. Three protections need attention.

**Redaction.** When a redact setting is on, the moment you set it marks how far back you can go. A version from before that point can ignore the setting and send the real values, so don't roll back to one.

**Blocks on dangerous cloud calls.** A variable turns these blocks on. Restoring saved files can remove or change it, in which case you set it again before the proxy restarts. Even with the variable in place, an older proxy can disregard it. The limit to rely on is therefore the permissions of the proxy's cloud identity and of any saved cloud credentials. To learn which state you are in, read the log of the restarted proxy and look for a new line named:

```
agent_proxy_dangerous_cloud_calls_blocked
```

If no new line of that name appears, the blocks are off. The log is written as JSON lines, either to standard error or to the file that `SELF_HOSTED_AGENT_PROXY_LOG_FILE` names.

**The runners' egress restriction.** Before a rollback you reopen the runners' direct access to the Anthropic API. That opening isn't limited to the runners themselves: while it lasts, sessions can reach the Anthropic API directly as well. Runners that register directly still send their sessions through the proxy, although those sessions hold tokens that also work without the proxy.